INC-2190 is a fictional incident, dated 2026-03-03, in the seed memory of Anthropic's "Ship Your First Managed Agent" workshop. In it, a Redis restart during maintenance emptied the SKU availability cache. Every lookup then fell through to the ledger aggregate on db-inventory, a database query that takes 200 to 500ms uncached. The write-up's lesson is that SKU availability is only fast because of the cache, and that anything bypassing it "turns a 40ms endpoint into a 500ms one." Because the failure raised no errors and showed up only as latency, it is easy to miss.